Changing the code and pushing is one way to clear a finding that Claude's managed Code Review service left on a GitHub pull request. The earlier thread gets resolved by the following review, provided that review judges the issue fixed. Before starting on an Important finding, meaning a bug to fix before merging, consider that a fix may already have been pushed to the branch. That can happen when PR Steward is on the pull request, so pull first.